An event ticketing company calls Claude Sonnet 4.6 through Amazon Bedrock. A new engineer, used to the first-party Claude API, adds 1.1x to the forecast for keeping traffic in the United States and wonders whether that figure carries over.

It doesn't carry over automatically. The 1.1x data residency multiplier, charged for US-only inference on Claude 4.6 and later models, depends on the platform. It applies on the first-party Claude API, on Claude Platform on AWS, and on Claude Models on Google Cloud (Anthropic managed). In Claude in Microsoft Foundry, it applies to deployments that use the US Data Zone Standard type.

Amazon Bedrock and Claude Models on Google Cloud (Google managed) are partner-operated and have independent regional pricing. The engineer should take numbers from Amazon Bedrock's price list. Claude Platform on AWS is a separate offering from Bedrock, and there the 1.1x figure would be correct.